On Monday, Tomás notices that one of his team's encryption key setups for Claude has a name he doesn't recognize. He wonders whether the label alone changed or something more substantial did too.

The Compliance API activity feed, part of the Claude API, logs an `org_external_key_updated` activity when a CMEK external key config (a key configuration backed by a KMS provider) is updated. He filters `GET /v1/compliance/activities` with `activity_types[]=org_external_key_updated` and reads the `updates` array. Each entry's `type` names the field that changed: `"display_name"`, `"geo"`, `"provider_config"` or `"unspecified"`. The strings `previous_value` and `current_value` show the before and after. A rename entry would look like this:

```json
{
  "type": "display_name",
  "previous_value": "analytics key",
  "current_value": "analytics key v2"
}
```

Because `updates` is optional, Tomás's code should cope with an activity that lacks it.